**Questions about retiring a Docker Compose host from an MCP tunnel**

These answers concern Claude Enterprise MCP tunnels where one host leaves and other installs remain.

*How do I stop the stack?*
From the install's deployment directory, stop the tunnel client and remove the containers, then take any daily renewal for this install off the host's schedule.

```bash
docker compose stop tunnel-client && docker compose down
```

*What if the directory produced more than one project?*
When `docker compose ls -a` lists other projects from the same directory, repeat the stop for each, adding the flag in both places:

```bash
docker compose -p <name> stop tunnel-client && docker compose -p <name> down
```

*Do I always need to move the certificate authority (CA)?*
No. The move is needed only when the departing host is a first host (the one set up first) and added hosts that use its certificate are staying. Promote one added host by copying all of `data/` apart from `connect-token`, with owner and mode unchanged. Remove any transfer copy, retain your `data/` backup, relocate the daily renewal, and recreate both containers on the promoted host.

*Which tokens are revoked?*
An Owner finds the host's own connect token and any setup token it got by name on the tunnel's page and revokes them. A connect token shared with another install is kept and replaced there after the last step.

*Why delete `data/`?*
Deleting it prevents a new install from using the CA again. Verify that a moved CA is on the new first host, then run `sudo rm -r /path/to/mcp-tunnel/data`. The full path protects other directories of the same name.